**How to mount an upload and clean up afterward in Claude Managed Agents (TypeScript SDK)**

A job that uploads a fresh input file for each Managed Agents session has to account for two files, because mounting produces a copy.

**1. Upload the file and keep its ID.**

```ts
const uploaded = await client.beta.files.upload({ file })
```

`uploaded.id` identifies the original file.

**2. List it as a resource when creating the session.**

```ts
const session = await client.beta.sessions.create({
  /* ... */
  resources: [{ type: 'file', file_id: uploaded.id, mount_path: '/data.csv' }],
})
```

The entry has three fields. `type` is `'file'`, `file_id` takes the ID from step 1, and `mount_path` gives the location at which the file is mounted. That path must be absolute, as `/data.csv` is.

**3. Expect a new ID in the response.** Session creation makes a session-scoped copy of the upload, so `session.resources[0].file_id` differs from `uploaded.id` even though you passed the latter in. Code that saves only the ID from the session object no longer has a record of the original.

**4. Delete only what is yours to delete.**

| File | ID | How it goes away |
|---|---|---|
| Original upload | `uploaded.id` | You call `files.delete(uploaded.id)` |
| Session-scoped copy | `session.resources[0].file_id` | Garbage-collected with the session |

The copy needs no cleanup step from you. The original stays until it is deleted explicitly, so a job that uploads on every run and never deletes leaves one more file behind each time. If the input was meant for a single run, call `files.delete(uploaded.id)` once you no longer need it.